**Q: Need the scope list for Zoom recording registration: registrants and the questions they answer.**

Five Cloud Recording endpoints handle this, and the partner-built Zoom plugin in Anthropic's knowledge-work-plugins repository lists their OAuth scopes in `granular-scopes.md`:

- Create a recording registrant: `cloud_recording:write:recording_registrant`
- List recording registrants: `cloud_recording:read:list_recording_registrants`
- Update a registrant's status: `cloud_recording:update:registrant_status`
- Get registration questions: `cloud_recording:read:registration_questions`
- Update registration questions: `cloud_recording:update:registration_questions`

Besides its base form, each of the five appears with `:admin` and `:master` suffixes. Creating a registrant uses the `write` action, while changing a registrant's status or the questions uses `update`.